The math-olympiad skill (version 0.1.0) belongs to the math-olympiad plugin in Anthropic's GitHub repository anthropics/claude-plugins-official. It solves competition math problems from the IMO, Putnam, USAMO and AIME by pure reasoning, without tools. A fresh-context adversarial verifier, meaning an agent that has not seen the solver's reasoning, then attacks the proof with specific failure patterns instead of a generic "check logic". The skill reports calibrated confidence and says "no confident solution" rather than bluff. If LaTeX is available, it produces a clean PDF once verification passes.